# A minimal `SKILL.md`

The minimal `SKILL.md` in the Agent Skills format has frontmatter containing two fields and no more: `name` and `description`. Frontmatter is the YAML header of the file, and it sits between an opening `---` line and a closing `---` line. The placeholder values below are replaced with the real skill name and a real description.

```markdown
---
name: skill-name
description: A description of what this skill does and when to use it.
---
```